The Set Plugin Installation Setting endpoint of the Claude Plugins API, `POST /v1/organizations/plugins/{plugin_id}/installation_settings/{target}`, returns 404 when `plugin_id` refers to a member-owned Plugin. A member-owned Plugin has shares instead of installation settings, so the path does not apply to it. The endpoint works with organization-owned Plugins, and the Plugins API is available only to Claude Enterprise organizations.